**A safety check that silently let a call through**

Dmitri administers Claude Code for a platform team and relies on a `PreToolUse` prompt hook to stop unwanted tool calls. One day he sees a message containing `more than 4,000,000 characters`, and the call that he expected to be stopped went ahead.

Prompt hooks and agent hooks in Claude Code are subject to a 4,000,000-character limit, and one that exceeds it doesn't run. For a `PreToolUse` prompt or agent hook, the consequence matters: when the hook is over the limit, a tool call that Claude makes directly isn't blocked. The oversized hook doesn't act as a denial.

The fix is to move the check into a command hook, which has no such limit. Dmitri rewrites his `PreToolUse` check as a command hook so that its size can't keep it from running.